Kwame, a freelance web developer, normally uses Claude Code with his claude.ai login, but months ago he also signed in with `ant auth login`. He wants to know which account pays if his claude.ai login ends in the middle of a project.

When a claude.ai login ends, Claude Code can continue on the sign-in from `ant auth login`, and that sign-in bills usage to his Claude Console organization. Claude Code 2.1.319 added a warning for this moment, so Kwame is told when his claude.ai login has ended and Claude Code is carrying on with the other sign-in.

The same release added a line at startup that names the Claude Console organization being billed, shown in a case where Claude Code uses the sign-in from `ant auth login`. Kwame reads that line to see which organization is charged.